A .NET developer looking for Anthropic's C# SDK by package name should know about a change from 2025-11-18. On that date NuGet publishing was enabled, and the README, which had been written for GitHub alone, was revised for NuGet. The same release, version 10.0.1, renamed the C# package, and the name it was given was `Anthropic`.